The Sanity plugin in the Claude marketplace covers four areas of work on the Sanity content platform. It is used to query and author content, to build and optimize GROQ queries, to design schemas, and to set up Visual Editing. The marketplace listing states these uses in one sentence: "Query and author content, build and optimize GROQ queries, design schemas, and set up Visual Editing."